The monthly AI bill keeps climbing, and a finance partner notices that the engineering team sends every job, from simple lookups to hard analysis, to the same model. He asks how a large company holds such spending down. Cox Communications, the broadband provider, matches the Claude model to the task, as Anthropic's case study of June 29, 2026 describes. Its division of labor has three tiers: Haiku handles retrieval and summarization, Opus takes the heaviest reasoning, and Sonnet covers the work in between. The stated reason is to keep costs down. For the finance partner, the question to bring to engineering is whether jobs have been sorted this way, with fetching and summarizing separated from the tasks that need the heaviest reasoning.